Before a university department's new brochure goes out, its communications officer has to confirm that the student who designed it in Canva followed the brand rules. She wants more than a quick look at the colors.

The brand-check skill in the Canva plugin for Claude runs brand-kit compliance checks. It audits a design across five dimensions: color palette, typography, logo treatment, copy tone and overall consistency. Issues are flagged with one of three labels: on-brand, off-brand or unverifiable. The result is therefore not a simple pass or fail, since a third label exists for points that cannot be verified. The officer can start the audit with the example prompt from the plugin's listing, "Check this Canva design against my brand kit", once the plugin is connected to the Canva MCP server, which it requires.